"Will our note-keeping survive a change of host?" asks the lead developer of a wedding-venue booking agent. The agent records each couple's decisions across months of chats, and the company hasn't settled on where it will access Claude next year.

The memory tool, which lets Claude create, read, update and delete files that persist between sessions, is stable on seven platforms:

- Claude API
- Amazon Bedrock
- Amazon Bedrock (bedrock-runtime)
- Claude Platform on AWS
- Claude Models on Google Cloud (Anthropic managed)
- Claude Models on Google Cloud (Google managed)
- Microsoft Foundry

On each one, the memory tool is available through the Messages API for all models. Claude only requests the file operations, and the booking agent's own handler runs them against storage the company controls. The couples' notes therefore stay in the company's infrastructure whichever of these platforms serves the requests.